**An address that should be handled like a key**

Error messages, tool results, and log lines are three places to keep free of hosted browser secrets when a driver for Claude's beta browser toolset (Python or TypeScript SDK) connects to a provider. The provider's API key is the obvious secret. Check as well whether the provider records sessions, since a recording duplicates what Claude viewed and entered and falls under that provider's retention terms. The less obvious secret, because it can contain a key, is the session's connection URL.